Priya maintains a finance dashboard and has been matching team names by hand between her activity reports and her token usage exports. The Claude API endpoint Get Token Usage By Dimension (`GET /v1/organizations/analytics/usage`) gives her a shared key. When `rbac_group_id` is in `group_by[]`, each row's `group.rbac_group_id` holds the RBAC group (team) as a tagged `rbac_group_...` ID. Without that grouping the field is not populated. The activity resources spell the key the same way, so a team has one ID across resources, and Priya can send it back as an `rbac_group_ids[]` filter value.

```bash
curl -G https://api.anthropic.com/v1/organizations/analytics/usage \
    -H 'anthropic-version: 2026-10-21' \
    -H 'anthropic-beta: analytics-usage-cost-2026-08-24' \
    -H "Authorization: Bearer $ANTHROPIC_API_KEY" \
    -d 'starting_at=2026-09-01T00:00:00Z' \
    -d 'rbac_group_ids[]=rbac_group_012rppKaSVsmTo6NqRDXQXNF'
```

The endpoint is in beta, needs an API key with the `read:analytics` scope or an Admin API key, and returns a 400 error for organizations with HIPAA readiness enabled.